"By a well-known theorem" is a phrase that Anthropic's math-olympiad skill rules out when a proof invokes a named result; it wants a precise citation such as "(Jacquet–Piatetski-Shapiro–Shalika, 1981)". The skill also separates outcomes from working, setting the equation that a step produces as display math while the algebra leading up to it stays inline. Both rules belong to the style conventions that the skill's `presentation_prompts.md` took from Aletheia samples.